# Worked example: configuring a Claude Code session in Windows PowerShell

Dana runs Claude Code v2.1.333 on Windows and wants three changes for one afternoon's session. Variables assigned in the shell last only for that terminal session, so she sets them in PowerShell before launching:

```powershell
$env:CLAUDE_CODE_DISABLE_IN_PROCESS_SHELL_READS = "1"
$env:CLAUDE_CODE_DISABLE_CRON = "1"
$env:CLAUDE_CODE_DISABLE_FAST_MODE = "1"
claude
```

The first line makes read-only Bash commands on Windows run in Git Bash rather than inside Claude Code. `CLAUDE_CODE_DISABLE_IN_PROCESS_SHELL_READS` requires v2.1.333 or later, so her version is the earliest that qualifies.

Her second line shuts off session-scoped scheduled tasks. `CronCreate` and the `/loop` skill become unavailable. The same variable also stops tasks that were already scheduled from firing, including any that are running mid-session.

The third line, `CLAUDE_CODE_DISABLE_FAST_MODE`, disables fast mode.

An assignment prints nothing when it succeeds, so Dana can confirm a value in the same shell:

```powershell
echo $env:CLAUDE_CODE_DISABLE_CRON
```

A colleague suggests a fourth variable, `CLAUDE_CODE_DISABLE_INLINE_SHELL_RM_PROMPT`, available in v2.1.288 or later. Claude Code normally reads a script passed to a shell with `-c`, for example `bash -c 'rm -rf ~'`, looking for critical-path removals. A value of `1` ends that reading. Claude Code would still check shell variable and positional parameter targets in such scripts, and its other critical-path checks would keep running. Dana leaves it unset because she wants inline scripts inspected. Had she wanted it, she would have added it to the PowerShell lines above, because Claude Code ignores a copy delivered through a settings `env` block.